A chess coaching app has always given the model a fixed token allowance for reasoning about a position. After the developer points it at Claude Sonnet 5, every Claude API call fails with a 400 error. The request contains this shape, with a number in place of `N`:

```text
thinking: {type: "enabled", budget_tokens: N}
```

This is manual extended thinking, where the caller sets a thinking budget by hand. Claude Sonnet 5 does not support it and answers with a 400 error. The feature was deprecated on Claude Sonnet 4.6 and is removed in Claude Sonnet 5.

The replacement is adaptive thinking combined with the effort parameter. Dropping the `thinking` field is enough to get adaptive thinking, since Claude Sonnet 5 uses it by default. Effort then tunes intelligence against token spend, with levels `low`, `medium`, `high` (the default), `xhigh` and `max`.